Before adding a new tissue batch to a saved model, a core-facility bioinformatician wants a record of where the original cells sat in the model's embedding.

Step 1 of the model surgery workflow in the scArches guide, part of the scvi-tools skill in Anthropic's bio-research plugin, does this. Model surgery means extending an existing scVI reference model with new data. The step loads the saved model, takes the reference AnnData object that the model carries in `reference_model.adata`, and stores the latent representation from before surgery under its own key:

```python
reference_model = scvi.model.SCVI.load("reference_model/")

adata_ref = reference_model.adata
adata_ref.obsm["X_scVI_before"] = reference_model.get_latent_representation()
```

The key `X_scVI_before` marks this embedding as the one computed before the reference is extended. The guide titles the step "Freeze Reference Layers".